**Q: We turned on "Block reads outside working directories" in Claude Desktop on 3P. If Claude runs a shell command or a script that opens a file elsewhere, does that get stopped too?**

Only partly. With `blockReadsOutsideWorkingDirectories` set, the outcome for shell commands depends on whether Claude Code's sandbox runs. The `allowedWorkspaceFolders` key turns that sandbox on for macOS, and for Linux and WSL2 where bubblewrap and socat work.

Where the sandbox runs, most reads in user folders are refused. Elsewhere, Claude Code asks if it spots such a read, unless Auto mode's check runs on Anthropic's API and decides. Auto mode is the mode in which Claude decides which actions need approval.

Scripts are the gap: Claude Code cannot see what a script or program reads, so don't rely on getting a prompt for those reads.